`list_amount` holds the list price in rows from `/v1/organizations/analytics/cost`, the cost endpoint of Claude Platform's Usage and Cost Analytics API (beta). Its sibling `amount` holds the cost once discounts are applied but before any credits. Each is a decimal string whose unit is cents, so a `list_amount` of `"1250"` represents $12.50 and has to be parsed from text before any arithmetic.